`storage_not_ready` is a 503 error that Messages API requests can return after a workspace gets a bucket for Enterprise Frontier Safeguards (EFS) on Claude Platform. The fix is to try the request again in a minute. A platform offering EFS to its customers should also verify the setup before it sends real traffic.